**Applying Claude Code permission rules to all your projects**

To have a permission rule follow you into every project, add it to your Claude Code user settings. That file is `~/.claude/settings.json`, unless you've set `CLAUDE_CONFIG_DIR`, in which case it is `$CLAUDE_CONFIG_DIR/settings.json`. A similarly named file in the same folder won't do the job, because it is local scope and gets read solely when a session begins in your home directory itself. That narrower file is `~/.claude/settings.local.json`.